"This is an automated response" undoes the whole benefit of a fast reply to a lead, according to Anthropic's Small Business plugin, and a compliment such as "I saw you're doing great work" gives the game away when no one actually looked. Claude is therefore instructed to write in plain terms as the owner, leave out automation disclaimers, and mention nothing beyond the prospect's own message. These are the "No automation disclaimer" and "No invented familiarity" rules of the speed-to-lead skill.